An MCP allow rule in Claude Code that was narrowed to approve just a subset of a tool's calls will approve none of them, because such a rule never matches. Claude Code expects allow rules for MCP tools to carry only a name, such as `mcp__puppeteer__*` or `mcp__puppeteer__puppeteer_navigate`. To stop particular calls, match on an input parameter and block those calls. The added part that breaks the allow rule is the specifier, known in a permission update as `ruleContent`.